**Q: `crc_rooms:master` in Zoom is read-only for sub accounts, right?**

No, it both views and manages. `crc_rooms:master` is a Zoom classic OAuth scope in the Conference Room Connector (CRC) group, and it covers a sub account's managed Cisco and Polycom rooms information. The scopes reference in the Zoom plugin's oauth skill (anthropics/knowledge-work-plugins) associates ten APIs with it.

Five concern managed rooms: Create a Managed Room, Get a Managed Room, List Managed Rooms, Update a Managed Room and Delete a managed room. The other five do the same for room templates: Create a Room Template, Get a Room Template, List Room Templates, Update a Room Template and Delete a room template.